Accepting mid-conversation system messages does not put a model on the list for effort changes inside `messages`. Claude Opus 4.8, Claude Fable 5 and Claude Mythos 5 take `role: "system"` entries, yet they are absent from the shorter effort list. That list holds Claude Haiku 5.5 with thinking on, Claude Mythos 5.1 and 5.2, Claude Fable 5.1 and 5.2, Claude Sonnet 5.5 and 5.6, and Claude Opus 5, 5.5 and 5.6, ten in all, subject to platform support. The Claude API feature in question is per-message effort, beta `mid-conversation-output-config-2026-07-01`.